A product developer at a training company wants a dashboard showing which Zoom workshops are live and how many people are in each, built from the notifications Zoom sends.

The `projectEvent` example in the Zoom plugin (anthropics/knowledge-work-plugins) projects webhook events into meeting state, meaning it applies each event to a stored record. A meeting with no record starts as `{ status: 'unknown', participants: 0, lastEventTs: 0 }`, and four events change it:

```ts
if (evt.event === 'meeting.started') current.status = 'in_progress';
if (evt.event === 'meeting.ended') current.status = 'ended';
if (evt.event === 'meeting.participant_joined') current.participants += 1;
if (evt.event === 'meeting.participant_left') current.participants = Math.max(0, current.participants - 1);
```

`meeting.started` sets the status to `in_progress`, and `meeting.ended` sets it to `ended`. `meeting.participant_joined` adds one participant. `meeting.participant_left` subtracts one, and `Math.max` keeps the count from falling below zero.